**Q: I've shipped with Zoom's native Video SDKs before. My understanding is that I shouldn't assume the Unity version matches them feature for feature. Am I right to be cautious?**

Yes. The Unity Video SDK skill in the partner-built Zoom plugin, part of Anthropic's knowledge-work-plugins GitHub repository, gives that warning: "Unity wrapper version may lag native SDK versions." Unity projects use the Zoom Video SDK through a wrapper, and the wrapper's version can be behind the native ones. The skill's advice is to validate feature availability before promising parity with native platforms. If you plan to tell a client that the Unity build will do what the native build does, check those features first. The skill lists the Unity API reference at https://marketplacefront.zoom.us/sdk/custom/unity/index.html.